Claude Models on Google Cloud exists in an Anthropic managed form and a Google managed form, and the form determines which models can serve customers under Enterprise Frontier Safeguards (EFS). EFS keeps safety data in a bucket that the company or its customer holds, and it is in beta on the Messages API in both forms. The Anthropic managed offering matches the Claude API's list of 16 models. The Google managed offering is limited to Claude Fable 5.2, Claude Fable 5.1 and Claude Fable 5.